A finance analyst, Adaeze, keeps a spreadsheet where she guesses each department's Claude usage in Word and Outlook from headcount. She wants real token numbers.

Her company is a Claude Enterprise organization, so it can route Claude for M365 telemetry to its own OpenTelemetry collector; direct-provider deployments on Amazon Bedrock, Google Cloud Vertex AI, Microsoft Foundry, or an LLM gateway can do the same. Each model call of the main conversation produces an `agent.stream` span, a timed record with attributes. The billed amounts are in `input_tokens` and `output_tokens`, and `model` gives the model ID used.

Three more attributes explain unusual calls. `max_tokens` is the maximum output tokens requested, `agent.message_count` is the number of messages in the conversation when the stream started, and `stop_reason` says how the call ended, with values such as `end_turn`, `tool_use`, and `max_tokens`.